The `xhigh` effort level is the default that Anthropic set for Claude Opus 4.7 in Claude Code. It was new as of April 2026, sits between `high` and `max`, and gives users more control over the tradeoff between reasoning and latency on hard problems. Anthropic said that existing Claude Code users who had not manually set an effort level would be upgraded to `xhigh` automatically. Manual adjustment of effort remains possible.